**We hand out Claude Code managed settings by group, but some people aren't in any of the groups we've ordered. What do they get, and where do I control that?**

They get the default Claude Code managed settings. In `rbac_groups` mode, members who belong to no RBAC Group in `rbac_group_order` (the organization's RBAC Group order) receive this default. The Claude API's beta Organization endpoints expose it at one path:

```
GET  /v1/organizations/claude_code/managed_settings/rbac_group_default
POST /v1/organizations/claude_code/managed_settings/rbac_group_default
```

The `GET` retrieves the default settings. The `POST` sets them or replaces them, and it can also clear them with `null`.